Workers answering questions about a hard mathematics problem get no running summary, no ledger of claims, no other workers' results and nothing from other rounds. All they read is one query file, with the complete problem statement after it. Anything earlier that the question depends on must be placed inside that file, and long passages are spliced from the relevant answer file with shell commands instead of being retyped. The judge leaves the problem statement out of the file. This self-containment requirement governs every query in `/math-proof:siege`, in the math-proof plugin of Anthropic's claude-plugins-official repository.